A parking-garage operator sells an API to app makers, and its support widget answers their setup questions. The Go developer behind it finds the best help paragraph, glues it to the question with string concatenation, and sends one long text. Nothing in the reply points back to the paragraph.

The Claude API has a block type for text you retrieved yourself, the `search_result` block, used for retrieval-augmented generation (RAG) with citations. In the Anthropic Go SDK, a single `anthropic.NewUserMessage(...)` call holds both pieces: the search result block with the passage comes first, and the question follows as a text block.

```go
response, err := client.Messages.New(context.Background(), anthropic.MessageNewParams{
    Model:     "claude-opus-5-6",
    MaxTokens: 16000,
    Messages: []anthropic.MessageParam{
        anthropic.NewUserMessage(
            anthropic.ContentBlockParamUnion{OfSearchResult: &anthropic.SearchResultBlockParam{
                Source:    "https://docs.example.com/auth",
                Title:     "Authentication",
                Content:   []anthropic.TextBlockParam{{Text: "Send the API key in the Authorization header."}},
                Citations: anthropic.CitationsConfigParam{Enabled: anthropic.Bool(true)},
            }},
            anthropic.NewTextBlock("How do I authenticate?"),
        ),
    },
})
```

Cited text arrives on each response `TextBlock`'s `Citations`.